**Lab exercise: your first file ID from the Claude Files API in Go**

*Goal.* Send a small text file to the Files API, the part of the Claude API that stores a file so later message requests can refer to it by an identifier, the `file_id`.

*Before you start.* Confirm that your project uses Claude API Go SDK 1.65.0 or later. The Files API is out of beta, so from that version on you reach it through `client.Files` and attach no beta header. The steps assume an SDK client named `client` and a context named `ctx`.

*Step 1.* Create a file called `upload_me.txt` in the working directory and put a line of text in it.

*Step 2.* Open it and upload it:

```go
f, _ := os.Open("./upload_me.txt")
defer f.Close()

meta, err := client.Files.Upload(ctx, anthropic.FileUploadParams{
    File: anthropic.File(f, "upload_me.txt", "text/plain"),
})
```

*Step 3.* Check `err`, then print `meta.ID`. That string is the `file_id` that subsequent message requests use to point at the file.

*What to notice.*

1. The method is named `Upload`. Typing `New` or `Create` out of habit gives the wrong name. `Upload` receives the context and an `anthropic.FileUploadParams` struct, and it hands back the file's metadata along with an error.
2. The `File` field accepts an `io.Reader`, Go's interface for a stream of bytes. The upload travels as a multipart request, and `anthropic.File()` supplies the filename and content type that go into that encoding.

*Extension.* Repeat the exercise with a PDF. Open `report.pdf` into a variable named `report` and change the helper call to `anthropic.File(report, "report.pdf", "application/pdf")`. The content type has to change along with the name, since `"text/plain"` described the text file.